**We hold a parent-organization Compliance Access Key and have several child organizations. My plan was one `axt-verify` job that pulls the child UUIDs from the Compliance API and loops over them. Any problem with that?**

Two things need to change. Each organization has its own Access Transparency transparency log (beta), identified by an origin string. `axt-verify` derives that origin from the UUID given to `--org` and rejects any checkpoint (the log's signed summary) whose origin line differs. Run one copy per child organization, each with its own `--org` and its own `--state` file.

Also, take the UUIDs from the Claude Console, never from the Compliance API responses you are verifying. Switch to the child organization in the account menu at the bottom of the Console sidebar and open `platform.claude.com/settings/organization`, or use the parent organization's list of organizations.